**My agent's repository is no longer mounted for it**

Picture a coding agent in Claude Managed Agents (beta) whose sessions relied on Anthropic to mount a GitHub repository and a few input files. After its tools move to a self-hosted sandbox on the team's own machines, that managed mounting ends. The team now has to stage the input files and mount the repository itself. The features it gave up are two session resources, `file` and `github_repository`, which cloud environments offer and self-hosted sandboxes don't.